# Architecture briefing: questions a platform lead asks about Claude Managed Agents

**On whose machines do the agent's tools run?** The environment decides, through `config.type`. With `"cloud"`, the container runs on Anthropic's infrastructure. With `"self_hosted"`, tool execution moves to infrastructure that the team operates.

**If someone reads our agent definition, do they see MCP tokens there?** The definition has no place for them. The agent's `mcp_servers` array declares each server as `{type, name, url}` only. Authentication comes from a vault, the resource that holds credentials, and every MCP server needs a credential in a vault that the session receives through `vault_ids`.

**How do credentials get into a vault, and who keeps them fresh?** In the Python SDK the call is `client.beta.vaults.credentials.create`. For OAuth credentials, Anthropic auto-refreshes tokens using the refresh token stored with them.

**Our monitoring vendor offers a CLI and no MCP server. Is it left out?** Vaults cover that case too. An `environment_variable` credential is meant for non-MCP services reached by a CLI, an SDK or a direct API call. The real value is substituted at egress, and inside the sandbox the variable holds a placeholder.

**Does the sandbox therefore never see that secret?** There is one condition. If a service sends the secret back, for example by echoing it in a response, the sandbox sees it.

**Is a vault tied to the agent?** The attachment point is the session. The agent declares which MCP servers exist, and `vault_ids` on the session supplies the credentials for that run.